When your computer is awake but offline in the middle of a Claude Code task, check the terminal to decide what to do about phone and browser access. No failure message means nothing is required: Claude Code is still retrying and will restore the link by itself once connectivity returns. A displayed failure means waiting for the network and then going through the reconnect-after-failure steps. This is how interactive Remote Control sessions handle extended outages, and local work can continue in either case.